Guests at a ski resort ask a concierge bot about lift passes and equipment rental. The bot sends `claude-opus-5-6` two documents, and the developer wants answers to point back to passages in both. Having switched the option on for the lift-pass rules, the developer assumed it covered the whole request.

Citations in the Claude API are turned on per document. In the C# SDK, each `DocumentBlockParam` that Claude should cite gets its own `Citations = new CitationsConfigParam { Enabled = true }`:

```csharp
new DocumentBlockParam
{
    Source = new PlainTextSource(liftPassRules),
    Title = "Lift Passes",
    Citations = new CitationsConfigParam { Enabled = true },
},
new DocumentBlockParam
{
    Source = new PlainTextSource(rentalTerms),
    Title = "Rentals",
    Citations = new CitationsConfigParam { Enabled = true },
},
```

Here `liftPassRules` and `rentalTerms` are the app's own strings. The resulting references arrive in `TextBlock.Citations`, which is null on any block that cites nothing.